**Staring at the response from an Agent Skill run. How far down is `file_id`, and what are the type names along the way?**

Go three levels into the Claude Messages API response content:

1. A content block of type `bash_code_execution_tool_result` is the outer layer.
2. That block holds a `bash_code_execution_result`.
3. The result holds `bash_code_execution_output` items, and each item carries a `file_id` for a generated file.

All three names begin with `bash` for one reason: the code execution tool runs the Skill's code through its Bash sub-tool. In the Python SDK, the levels correspond to `block`, `block.content` and the items in `block.content.content`, where `block` is an element of `response.content`. Current code execution tool versions return these result types. Pass the `file_id` to the Files API to download the file.